A data analyst has Claude Desktop run several jobs on a timetable. After a mid-December update, the analyst who reviews the provider bill notices that quick runs look cheaper, while one job with long waits in the middle looks more expensive.

A caching change to scheduled tasks can explain both. In Claude Desktop v19.28495.1 (2026-12-15), scheduled tasks in third-party (3P) deployments began asking the model provider to cache the conversation for five minutes instead of an hour. The change applied to installs without the Admin Console.

A five-minute cache costs less to write than a one-hour cache, which favors runs that keep moving. The release also carried a warning: a run that pauses for longer can cost more. The analyst should check whether the expensive job pauses for more than five minutes, since that kind of run is the one the warning describes.